Before an earnings update goes out, it has to be checked in five areas: what it says (Content), how it is laid out (Formatting), whether its figures are right (Accuracy), how its data is attributed (Citations, which is flagged as mandatory), and how current it is (Timeliness). That pre-publication review is the Step 15 Quality Checklist in the earnings-analysis skill, which Anthropic publishes in the earnings-reviewer plugin of anthropics/financial-services.